A QA engineer named Hana keeps a folder of recorded JSON messages captured between a Model Context Protocol (MCP) client and server. Her regression tests replay them. After reading that request parameters were split into their own type definitions, she wonders whether every recording has to be captured again.

They do not need recapturing on account of that change. The split was introduced by SEP-1319 ("Decouple Request Payload from RPC Methods Definition"), an MCP proposal created on 2025-08-08 with status Final, and it does not alter the on-the-wire JSON format, meaning the actual messages that clients and servers exchange. A `tools/call` request still carries `params` with a `name` string and an optional `arguments` object. The name `CallToolRequestParams` labels a schema in the specification, and the JSON payload is identical to before.

Hana's recordings could still be affected by protocol changes made after SEP-1319 was finalized, which she checks in the current MCP specification and its changelog.